**Headers for Create Tunnel Certificate (Admin API)?**

Which are mandatory?

**Answer:** Of the two Anthropic-specific headers, only `anthropic-beta` is required. Create Tunnel Certificate, `POST /v1/organizations/tunnels/{tunnel_id}/certificates`, is a beta endpoint, so each request must carry the value `mcp-tunnels-2026-05-19`. The `anthropic-version` header is an optional string.

```bash
-H 'anthropic-beta: mcp-tunnels-2026-05-19'
-H 'anthropic-version: 2026-10-21'   # optional
```

Be careful with the date in the beta value. `mcp-tunnels-2026-06-22` belongs to `/v1/tunnels` on the Claude API, which supersedes this endpoint. The Admin API version is deprecated and will be removed after a migration window, so `mcp-tunnels-2026-05-19` is for existing integrations.